**Long-running work without a wrapper**

Minutes at best and hours at worst: that is the range for one eval run on a Claude-powered app in `/claude-api hillclimb`. Making the user wait through it is one mistake, and handing the command to an `Agent` subagent is another. During the run the main session should remain open for questions and able to start the analyzer, which is the sole subagent in the loop. What achieves this is executing the eval command as a `Bash` call with `run_in_background: true`.